The `user-profiles-2026-09-04` beta, like every earlier user profiles beta, removes enforcement information from Claude API user profile calls. With one of them in the `anthropic-beta` request header, responses omit both `enforcement_status` and `enforcement_actions`, the fields that report Anthropic's restrictions and bans on an end customer. The `enforcement_status[]` list filter also returns a `400`. Take the user profiles beta out of the header, and leave any other betas where they are.